To point a review comment at lines 10 through 15 of `package.json`, a GitHub link ends in `package.json#L10-L15`: the file name, then a `#` sign, then a range in the form `L[start]-L[end]`. Earlier in the URL, the repository name has to be that of the repository under review.

```
https://github.com/anthropics/claude-code/blob/c21d3c10bc8e898b7ac1a2d745bdc9bc4e423afe/package.json#L10-L15
```

Claude is told to build the code links in its inline comments this way by the `/code-review` command of the code-review plugin, found in anthropics/claude-plugins-official.